**MCP hard-freeze fixes come with a recorded vote and validation results. Wouldn't that expose an undisclosed vulnerability?**

The record doesn't have to be public immediately. Under SEP-3398, the Model Context Protocol (MCP) process proposal accepted on 2026-10-14, security-sensitive details of changes made during hard freeze, which begins 1 month before a specification release, follow MCP's existing security reporting and disclosure process. While an embargo is in effect, the decision and validation record is kept in the restricted channel. It is published once disclosure permits, so an embargo delays the public record without removing it. A fix for a critical security vulnerability still needs approval through a full Core Maintainer vote.